Kwame consults for a manufacturing client whose data work is spread over several Google Cloud services. Some of it sits in Spanner, some in BigQuery, and other parts involve Dataproc. He needs to build a process that runs from start to finish across them, and before recommending a helper he wants to know which services it names.

The Claude marketplace listing for the Data Agent Kit Starter Pack plugin gives a specific answer. It says the plugin's skills orchestrate end-to-end workflows across four Google Cloud services: BigQuery, Spanner, BigLake and Dataproc. All three that Kwame's client uses appear there, with BigLake as the fourth.

To put it to work, Kwame would install Data Agent Kit Starter Pack and describe the workflow in natural language prompts in his preferred coding agent, which is how the listing says the plugin is used.